**Q: I'm new to valuation work and reading Anthropic's financial-services repo. How does the dcf-model skill say a model's quality should be controlled?**

Four quality-control practices appear in the dcf-model skill, which builds discounted cash flow (DCF) models in Excel and lives in Anthropic's anthropics/financial-services GitHub repository:

1. **Cross-check calculations:** verify the math in multiple ways.
2. **Stress test assumptions:** run sensitivity analysis, which recomputes the valuation under different input values, to make sure the model is robust.
3. **Peer review:** have someone else check the formulas.
4. **Version control:** save versions as the work progresses.

The first two test the numbers themselves, the third brings in a second person, and the fourth keeps a record of earlier states of the model.